**`ANTHROPIC_MODEL` and `CLAUDE_CODE_EFFORT_LEVEL` against flags and commands**

`ANTHROPIC_MODEL` and `CLAUDE_CODE_EFFORT_LEVEL` show that Claude Code has no single ranking between environment variables, CLI flags and in-session commands. `ANTHROPIC_MODEL` gives way: the `--model` flag and the `/model` command both override it. `CLAUDE_CODE_EFFORT_LEVEL` goes the other direction and overrides both the `--effort` flag and the `/effort` command. The order is decided feature by feature, so one pair tells you nothing about another.